A real estate briefing agent returns thin search results with no sign of trouble, but it hits a clear error whenever it opens a city planning page. Its developer suspects two separate bugs. The agent runs on Claude Managed Agents (beta header `managed-agents-2026-04-01`) in a cloud environment with `limited` networking.

One setting can explain both symptoms. In such an environment, the `allowed_hosts` list applies to the web tools at runtime, and the two tools react differently to a host it does not match. A `web_fetch` call for a URL on that host comes back as an error result with the code `url_not_allowed`. `web_search` simply leaves results from that host out.

Missing search hits are therefore a reason to review `allowed_hosts`, even without an error to point at it. Adding the planning site's host there lifts this environment restriction for both tools.